**Will counting tokens on a request with a large JSON schema trigger the schema compile step?**

It won't. Token counting works with Claude structured outputs, the feature that makes responses follow your schema, and it counts the tokens without compiling the schema.

Compilation is part of actually running a JSON outputs request: the Claude API compiles the schema in `output_config.format` before Claude runs, and for a large schema that step can add latency. A token count skips it. When you do send the real request, keep in mind that Claude automatically receives an additional system prompt explaining the output format, which raises your input token count slightly.